**Our nightly build runs as a Claude async tool, and I'd hate to lose it because the API was unreachable for a while. What's the approach?**

Add your own retry layer on top of the SDK's. In Anthropic's "Build an async tool loop" tutorial, the SDK retries a failed Messages API request up to 10 times, which usually takes under a minute (longer if the API says how long to wait). Once those retries run out, the loop ends and cleanup stops the background work.

For work that has to outlast this, catch overload errors and connection errors around the request. While calls are still running, send the request again. Put a delay between attempts and set a limit on them, so the resending doesn't continue without end.